A finance director reviewing a request for new ad software asks whether the vendor uses its own product and what it got from it. Runway does. Using Runway Ads, its ad agent that defaults to Claude Opus 5.5, for its own marketing, Runway grew its output from 77 ads a week to about 900, roughly 12x. According to Runway, return on ad spend doubled, conversion was 34% higher and cost per subscriber was 41% lower. The company also attributes more than $100M in additional annual recurring revenue directly to its performance marketing. These figures appear in Anthropic's case study on Runway and are Runway's own claims about its own campaigns, which is how the finance director labels them in her review.